**I assumed inviting people to a Claude chat was a paid feature. I'm on Free and can't find it in the phone app. Is that why?**

Your plan isn't the reason. Sharing a chat with specific people by email invite works on every Claude plan: Free, Pro, Max, Ultra, Team and Enterprise. The obstacle is the app, because you can't yet send these invites from the mobile app. Open the chat on claude.ai on the web and share it from there.

The restriction covers sending only. When someone shares a chat with you, you can open it on any device, your phone included.